**Getting a plain string out of a Messages API response in Python**

Code that needs Claude's answer as one string has to collect it from the response's content blocks. A generator expression can do so while skipping every block that is not text, reading `block.text` only where `block.type` equals `"text"`. The pieces are then joined with nothing between them:

```python
"".join(block.text for block in response.content if block.type == "text")
```

That expression is how the Claude Cookbook's "Using Haiku as a sub-agent" recipe reads the result of `client.messages.create` in the Anthropic Python SDK.